Three community registries of legal skills are already listed when someone starts from the default allowlist in Anthropic's claude-for-legal repository. One is lpm-skills, and the other two, awesome-legal-skills and agent-skills, come from Lawvable. The maintainers describe them as "the community registries we've reviewed." This pre-configured allowlist belongs to the Legal Builder Hub, the plugin that browses GitHub registries and installs community legal skills.